**Decision guide: does the MotherDuck integration fit a team's work in Claude?**

The questions below match common situations against what MotherDuck's Claude marketplace listing says about its integration.

*Is the data in MotherDuck?* The integration links AI assistants to a user's MotherDuck data warehouse, so it is relevant to teams whose data lives there. Its listing, headed by the tagline "Get answers from your data", is also the place from which it can be added to Claude.

*Does anyone need to know SQL?* The listing says no. It describes exploring, visualizing and managing warehouse data through natural language, with "no SQL skills required."

*Has the team built a semantic model or configured anything in advance?* According to the listing, neither step is a requirement. The integration is described as working with real-world data without semantic models and without pre-configuration.

*Do answers need to reach colleagues and remain current?* For this need the integration offers Dives. A Dive is an interactive visualization in which an answer can be saved and shared with teammates, and the listing says that Dives stay up to date with the latest data.

A team that keeps its data in MotherDuck, has members who do not write SQL, has built no semantic model and wants shareable, current visualizations matches each point of the listing's description. All of these capabilities are claims made by the listing itself.